**What files does the algorithmic-art skill produce, and in what order?**

Three file types, made in two steps. The `algorithmic-art` skill in Anthropic's `anthropics/skills` repository first has Claude create an algorithmic philosophy, meaning a computational aesthetic movement described in writing, and save it as a `.md` file. In the second step, Claude expresses that philosophy as p5.js generative art, which yields `.html` and `.js` files.

Each extension has its own role: `.md` files hold the philosophy, `.html` files are the interactive viewer, and `.js` files contain the generative algorithms. The written philosophy comes first, and the code follows from it.